**An agent pasted a draft product name into memory that we've since dropped. We archived the store already. Can the old snapshot still be wiped?**

It can. Memory versions in Claude Managed Agents are immutable snapshots, but RedactMemoryVersion clears what one of them holds, and redaction keeps working on an archived store:

```
POST /v1/memory_stores/{memory_store_id}/memory_versions/{version_id}/redact
```

Four fields are emptied: `content`, `content_sha256`, `content_size_bytes` and `path`. The actor and the timestamps are preserved, so the record of who made the change and when stays in place. The call targets one `version_id`, so if the name appears in several snapshots, find them with ListMemoryVersions and redact each. Raw requests to this beta endpoint use `anthropic-beta: agent-memory-2026-07-22`.